Three jobs make up a HIPAA-ready setup of Claude Code, and each belongs to a particular role. Getting developers' computers ready falls to an IT or security administrator. Switching on cloud features, which the unified HIPAA configuration on Claude Enterprise plans includes but doesn't enable by itself, is done by an Owner. Applying the HIPAA configuration itself is the task of the Claude organization's Primary Owner.